A paralegal tries to add Claude to Google Docs on her work account and gets "This application is not allowed by your administrator." A colleague sees only a greyed-out install button. She is about to start digging through her Claude settings.

Both symptoms mean the same thing for Claude for Google Workspace, the sidebar extension for Docs, Sheets, and Slides: their Google Workspace admin has to allow or install Claude first. Many organizations block Google Workspace Marketplace installs by default.

The message comes from Google, not from Claude, and only a Workspace admin can clear it. She should therefore send the request to that admin, who can allowlist Claude or install it for the organization. The extension is in beta for Pro, Max, Ultra, Team, and Enterprise plans, so she also needs one of those.